**Same edited history, two models: Claude Opus 5.6 returns a 400 and Claude Opus 5.5 answers normally. Is one of them broken?**

Neither is. Both have preserved thinking and run the prefix check, which fails when content before a returned thinking block has changed. What follows a failure depends on the model.

Unless you choose a behavior with `prefix_mismatch_behavior`, Claude Opus 5.6 returns a 400 error, while Claude Opus 5.5 might return a 400 or no error. With no error, the failing blocks reach the model as input and you're billed for them. Message Batches API items that leave the parameter unset are an exception: they get no error, and the API can drop the failing blocks. Defensive code handles both outcomes, the 400 and the silent case.